Diego, who manages endpoints for an architecture firm, pushed his tenant and client IDs to a test laptop and opened Claude, expecting a prompt to log in with a work account. He wants to know what triggers that prompt.

Claude Desktop on 3P with Microsoft Foundry shows a **Sign in with Microsoft** page at first launch when two conditions hold: the Entra ID tenant and client IDs are set (`inferenceFoundryTenantId` and `inferenceFoundryClientId`), and `inferenceCredentialKind` is `interactive`. Diego should check that the credential kind has that value alongside the two IDs.

Clicking the button on the page starts a sign-in against `login.microsoftonline.com`. What follows is decided by `inferenceFoundryAuthFlow`: a verification code to enter in the browser when the key is unset or `device-code`, a browser sign-in with no code for `browser`, or the operating system's Microsoft account picker for `broker`.